Kofi freelances for a podcast studio that interviews guests over Zoom. The studio wants the conversations as text and also wants them recorded. The Zoom plugin's zoom-rtms skill, found in the anthropics/knowledge-work-plugins repository, gives a separate reading path for each goal with Zoom Realtime Media Streams (RTMS), and both paths end in the same guide.

To get meeting transcripts, the skill lists the SDK Quickstart, then the transcript configuration in Media Types, then the AI Integration guide (`examples/ai-integration.md`), which covers Whisper, Deepgram and AssemblyAI.

To record meetings, it starts with audio and video configuration in `references/media-types.md`, moves to the SDK Quickstart for receiving media, and finishes with gap-filled recording at `examples/ai-integration.md#audio-recording`. Kofi reads the AI Integration guide for the three transcription options and returns to its audio-recording part when he builds the recorder.